# Worked example: refreshing a hillclimb results page after a round

A developer using the `claude-api` skill's hillclimb workflow, which grades application variants round by round, asked for a dashboard alongside `report.html`. The figures below are illustrative.

**While round 3 is running.** Two of four cases are complete, so the round is labelled in the `N/M cases` form as `2/4 cases`. Long content is collapsed by default.

**When round 3 finishes.** The report builder runs first and writes `trajectory/scores.tsv`. The dashboard script then overwrites the existing dashboard file; it does not create a new one for this round. Per-case scores come from `trajectory/scores.tsv`. All numbers are computed from the run's files, which include `results.jsonl`, `_state.json` (split and best), `errors.jsonl` and `vN/change.*`. None is entered manually.

**The mean.** Each case had three reps, meaning repeated attempts, graded 1 or 0:

| Case | Rep outcomes | Mean over status-ok reps |
|---|---|---|
| a | 1, 1, 1 | 1.0 |
| b | 1, 0, error | 0.5 |
| c | 0, error, error | 0.0 |
| d | 1, 0, error | 0.5 |

The builder's method averages within each case over status-ok reps and then across cases: (1.0 + 0.5 + 0.0 + 0.5) / 4 = 0.5. Pooling the eight ok reps would give 5/8 = 0.625, which would not match `report.html`. The dashboard shows 0.5 and counts the four errored attempts beside it.

**Without a JavaScript runtime.** If the machine has neither `node` nor `bun`, the builder cannot be run. The per-case column is then calculated from `results.jsonl` in the same way as the builder would.